**Building an alert for MCP failures in Java. What fields does the event give me?**

Listen for `session.error`. When a Model Context Protocol (MCP) server fails, a Claude Managed Agents (beta) session emits that event with `mcp_server_name`, the name you gave the server on the agent, and `retry_status`. In Java and PHP these read `mcpServerName` and `retryStatus`. C# uses `McpServerName` and `RetryStatus`, and Go uses `MCPServerName` and `RetryStatus`.

The error type takes one of two values, which makes a handy split for routing alerts. `mcp_connection_failed_error` means the server couldn't be reached or the organization turned off the MCP connector. `mcp_authentication_failed_error` means authentication with the server failed.